An operations engineer named Tomasz runs several copies of an MCP server behind a load balancer. A long report job starts on one copy, but the follow-up status checks sometimes land on another copy that holds nothing about the job.

The Model Context Protocol (MCP) Tasks Extension proposal, SEP-2663 (created 2026-04-27, status Final), gives the balancer something to route on. In this extension, a task is an asynchronous handle for a `tools/call` request, identified by a `taskId`. Over the Streamable HTTP transport, clients MUST put that ID in the `Mcp-Name` header on `tasks/get`, `tasks/update` and `tasks/cancel`. Transport intermediaries and load balancers can use the header to send later requests for the same task to the server instance that holds its state, which is typically required for correctness. Tomasz can route on `Mcp-Name` to keep each task's traffic together.

SEP-2663 is preserved as a historical record, so later protocol changes appear only in the current MCP specification.